**Q: Staffing an AI center of excellence: which roles?**

A: Anthropic's Enterprise AI Transformation Guide lists three kinds of members for a center of excellence, the specialized team that sustains and expands AI capabilities. Technical architects understand system integration and data flows. Domain experts, drawn from each major function, translate business needs into AI opportunities. Data scientists optimize model performance and identify emerging capabilities. On structure, the guide advises clear accountability and cross-functional representation, and the reason it gives for that representation is to prevent siloed thinking.